# Test plan: proving that a TypeScript Managed Agents loop stops at the right time

These cases exercise the exit logic of a TypeScript client that follows dynamic workflow runs in Claude Managed Agents (beta). `openRuns` is the `Set<string>` of run IDs that have started and not ended. The code under test, with unrelated cases trimmed:

```typescript
loop: for await (const event of stream) {
  switch (event.type) {
    case "workflow_run.created":
      openRuns.add(event.workflow_run_id);
      break;
    case "workflow_run.status_ended":
      openRuns.delete(event.workflow_run_id);
      console.log(`Run ${event.workflow_run_id} ended: ${event.result.type}`);
      break;
    case "session.status_idle":
      if (openRuns.size === 0 && event.stop_reason.type === "end_turn") break loop;
      break;
    case "session.status_terminated":
      break loop;
  }
}
```

1. **The last run ends.** Feed `workflow_run.created`, then its `workflow_run.status_ended`. Expect the ID removed, the result type logged and the loop still reading.
2. **An `end_turn` idle follows.** Expect an exit, because that one `session.status_idle` meets both conditions.
3. **An `end_turn` idle arrives with a run open**, as can happen when a run is paused. Expect no exit.
4. **An idle has `budget_reached` or `retries_exhausted`.** Expect no exit, even with an empty set. The loop goes on waiting, and any handling for those two stop reasons is code that the developer adds to the `session.status_idle` case.
5. **`session.status_terminated` arrives with a run open.** Expect an exit, since this case never checks `openRuns`.

Cases 2 and 5 are the loop's only two ways out, and both depend on the label. Within `switch`, a bare `break` just advances to the next event, so replacing `break loop` with `break` should make both tests fail. A Python client tests `if not open_runs and event.stop_reason.type == "end_turn": break` and needs no label, because `break` inside `match event.type` leaves the `for` loop.